Last month, Samir got a useful breakdown of his food truck's sales from AI, and the totals matched his own records. This month he can't remember what he shared or how he asked, so he is improvising and assuming the answer will be right again.

Claude Academy's AI Fluency for Small Businesses course advises building validated approaches, not blind trust. The method is to document what works so you can replicate it next time.

Samir can do this with a simple note. Once he has verified an output against what he knows about his sales, he writes down what produced it: for example, the tool he chose, the details he stripped from the file, the goal he stated, and the checks he ran. Next month he follows the note instead of starting over, and he still verifies the new result.